A consultant sets up Claude for Manufacturing for several plants and would like to reuse one plant's settings file as the starting point for the next. He wonders whether the labor and margin figures should sit in that same file.

They should not. The plugin's `shared/secret-config.md` says that the `onboarding` skill, which sets a plant up, captures a small set of commercially sensitive values, and that the first rule for handling them is storage. The rule reads: "Storage — the encrypted/secret side of config, not a plain-text config file that could be committed to a repo or copied between customers. The rest of the config can live in the clear."

So the sensitive values stay out of any plain-text file that could be committed or copied, and the remaining settings can stay readable.